The volunteer developer at a food bank has a working prompt that sorts donation offers, and the director has asked which Claude model to pay for. He has no procedure for answering.

Claude Academy teaches a five-step method built on an eval, a set of cases that each pair an input with an expected answer written by a person:

1. Decide how accurate a model must be.
2. Score each model on the same cases.
3. Work out what one call costs.
4. Compare models by what each completed task costs.
5. Pick the model with the accuracy needed at the lowest cost.

He starts by agreeing with the director on the share of offers that must be sorted correctly, then runs each candidate Claude model on the same past offers. Cost enters at step 3, after accuracy has been measured.